`group_by` in the Usage and Cost Analytics API accepts up to five dimensions. The parameter is written `group_by[]` in cURL, `groupBy` in Java and PHP, and `GroupBy` in C# and Go. Grouping by `claude_project_id` counts as one of the five, whereas grouping by project tags doesn't count toward them. Project and project tag grouping is a beta feature under the header `analytics-usage-cost-2026-08-24`.